**Q: Does strict mode reach MCP tools in the Claude API, or only the ones I define by hand?**

It reaches more than hand-written tools, but not the MCP connector. Strict tool use is set with the `strict` property on a tool definition, and it makes tool names and inputs follow your tool definitions:

```json
"strict": true
```

Every tool accepts it except four: `mcp_toolset` (the MCP connector, which requires a beta header), the computer use toolset `computer_toolset_20260801`, the browser use toolset `browser_toolset_20260801`, and the wait tool `wait_20261101`, which returns a 400 error for it.

One more restriction applies to your own tools: a user-defined tool with `strict: true` can't list a code execution caller in `allowed_callers`.